Most jobs in Rafael's insurance-quote agent finish promptly, but a few drag on far longer than the rest, and those are the ones customers complain about. His workaround so far has been watching a dashboard and killing stragglers by hand.

The Claude Cookbook notebook "Latency Optimization on the Claude API" lists limiting the longest task as one of its six latency levers. The idea is to bound the slowest tasks with limits. Those limits can be enforced in either of two places: by Rafael's own code or by the Claude API. This lever targets the slow outliers specifically, which is where his complaints come from. Because the notebook's goal is the fastest configuration that still meets an accuracy bar, he should check any limit against an eval of his agent's answers.